A solo developer selling a puzzle-design assistant for escape rooms reads about "Mythos" in a forum thread and plans to make it the app's engine. The developer's one-person company has not been verified.

In Claude Platform naming, "mythos" and "mythos 5.2" both mean Claude Mythos 5.2, model ID `claude-mythos-5-2`. That model is available to verified organizations only. Every other organization should use Claude Fable 5.2, `claude-fable-5-2`, in its place, which is also the model matched to requests for the "most capable model".

A small Python switch records the rule, with a flag that the developer sets by hand:

```python
ORG_IS_VERIFIED = False
MODEL = "claude-mythos-5-2" if ORG_IS_VERIFIED else "claude-fable-5-2"
```

With the flag as shown, the escape-room app calls the Claude API with `claude-fable-5-2`.